# Choosing a subject check for the Claude Tag gateway sample

After it verifies a Claude Tag identity token, the sample gateway in anthropics/claude-tag-wif-gateway-sample maps the token's claims to a principal, an identity in your own system. Its README ranks the ways to do this.

**If your use case allows exact subjects, pin them.** Put exact-match entries under `principals` in `config.yaml`, adding only subjects that begin with your organization's Subject prefix. No other check in the sample is as strong, and this one is the default. The cost is upkeep: an entry needs updating when its channel is recreated.

**If you cannot pin, require your organization at minimum.** The README offers two routes. One requires your organization's prefix on the `sub` claim through the opt-in `organization_principals` entry. The other checks `iss` together with the `tenant` claim, which holds your organization ID. The sample does not implement the `tenant` check.

**If every agent should get the same access, use the organization entry.** Key an `organization_principals` entry by this prefix:

```
wimse://identity.anthropic.com/org/<YOUR_ORG_ID>/agent/
```

The value must be complete and must end in `/agent/`. Any other value stops the gateway from starting, which guarantees that one organization ID never matches another that merely begins with the same characters.

**If you are considering a channel mapping, prefer the subject checks.** The sample shows a mapping on the token's `slack_channel_id` claim, commented out under `channel_principals`. A custom endpoint can authorize on any claim because it verifies the whole token itself. A channel mapping, however, checks neither the agent nor the organization, which makes it the weakest option.